The finance staff of a solar-panel installer track project margins in Excel workbooks, using an in-house costing method. A Python developer has uploaded that method through the Skills API and now wants one agent that knows both spreadsheets and the company's method.

Claude Managed Agents covers this with two skills attached to the agent definition: Anthropic's pre-built `xlsx` skill, referenced by name, and the custom skill, referenced by its Skills API ID (`skill_abc123` here). The agent uses each automatically when it is relevant to the task.

```python
agent = client.beta.agents.create(
    name="Financial Agent",
    model="claude-opus-5-6",
    system="You are a financial analysis agent.",
    skills=[
        {"type": "anthropic", "skill_id": "xlsx"},
        {"type": "custom", "skill_id": "skill_abc123", "version": "latest"},
    ]
)
```

The call uses the `managed-agents-2026-04-01` beta. A TypeScript service passes the same `name`, `model`, `system` and `skills` fields in a single object to `await client.beta.agents.create({...})`.